**Which header holds the API key after an upgrade to `2026-10-21`?**

A developer who inspects outgoing requests after upgrading an Anthropic SDK or the `ant` CLI to a release for Claude API version `2026-10-21` will no longer find the API key in `X-Api-Key`. The key now travels as a bearer token, in the form `Authorization: Bearer <key>`. Both forms remain valid on the server side, because the Claude API takes the key from `X-Api-Key` or from `Authorization`.